Priya runs finance for a logistics startup and asked the engineering lead for one number: what each automated check of a pull request will cost. He couldn't give her one, and he wasn't dodging. Claude Code Review has no flat per-review price. Total spend comes from two things together: what each review costs and how many reviews run.

The cost of a single review scales with four factors: the review level chosen, the size of the change, the complexity of the surrounding code, and how many candidate issues need verification. A one-line fix in a simple module and a sprawling refactor in tangled code therefore won't cost the same. The number of reviews depends on how often reviews run in each repository, so Priya's budget line needs both a per-review estimate and a count.